**Updating a transcript row that is already showing**

When the value in a Claude Code mod's terminal transcript row changes, say a build result, the mod updates the line by redrawing that row. Placing it again doesn't create another line while the original remains in the transcript: no second row is added, and the mod receives the first row's `requestId` back. That is the behavior of calling `$.ui.place` twice with one `id`, such as `build-status`, in Claude Code v2.1.314 or later.